**How to Decide What to Hand Off as a Scale-Stage Founder**

These steps follow Anthropic's "The Founder's Playbook: Building an AI-Native Startup," which describes Scale as the stage after Idea, MVP and Launch. At this point your role moves from builder toward public-facing executive, and analyst briefings and IPO roadshows start claiming attention while you work to preserve a lean, AI-centered structure.

1. **List what only you should do.** The guide suggests asking Claude to build this list. It could include product narrative decisions, board relationships, enterprise deals and founder-to-founder conversations.

2. **Treat the remainder as candidates.** Anything missing from the list is a candidate for delegation or for automation with Claude Cowork. The guide's broader point is that founders can use Claude, Claude Code and Claude Cowork to keep scaling in the same way they built.

3. **Find the knowledge that exists nowhere else.** The guide calls this the fundamental challenge of delegation: identifying institutional knowledge that lives only in your head or in undocumented workflows.

4. **Codify it.** Turn that knowledge into systems that are documented, auditable and transferable.

5. **Mature the systems, then trust them.** Creating systems was the work of Launch. At Scale the work is to bring them to the point of being fully trustworthy and then to rely on them in practice. For a founder who has been hands-on since day one, the guide notes, this can be as much a psychological challenge as a structural one.

6. **Watch the pace.** If you hand off too much too quickly, particularly to AI-automated systems, critical decisions get made without crucial context that only you can supply. If you hold on too long, you can become a bottleneck.